**What a server needs before Anthropic Python SDK v1 is installed**

Ingrid administers the build images for a regional newspaper. A developer asks her to prepare for v1 of the Anthropic Python SDK, and she has to decide how much to rebuild. The current image runs Python 3.9, and an older internal tool on it depends on the Pydantic v1 library.

Only the interpreter has to move. Version 1 of the SDK raised the minimum supported Python version from 3.9 to 3.10, so her image needs Python 3.10 or newer. Nothing else about the environment has to change. In particular, Pydantic v1 and Pydantic v2 both remain supported, which means the older tool does not force a Pydantic upgrade.

Once Python is updated, the developer installs the SDK:

```sh
pip install --upgrade "anthropic>=1,<2"
```